Claude Platform on AWS matches the Claude API's model list for compaction and preserved thinking except that Claude Mythos 5.2 and Claude Mythos 5.1 are left off. The feature, a Messages API beta, lets thinking blocks stay valid in turns kept after a summary that the API wrote. Seven models remain available there: Claude Fable 5.2, Claude Fable 5.1, Claude Opus 5.6, Claude Opus 5.5, Claude Sonnet 5.6, Claude Sonnet 5.5, and Claude Haiku 5.5.